A veterinary clinic's scheduling assistant needs to reach a remote tool server for appointments. The developer has the server's web address and an access token ready, and wants to know where each belongs in the agent definition on AWS.

On Claude Managed Agents for Amazon Bedrock (beta), MCP servers are AgentCore Gateways. Amazon Bedrock AgentCore Gateway is the AWS service that gives agents their MCP tools, and a gateway is named by its Amazon Resource Name (ARN) instead of by URL. The developer therefore supplies the gateway's ARN rather than the web address.

The token belongs with the gateway, because a gateway holds its tools' credentials. Credential vaults are not available on Amazon Bedrock. The gateway also sets the tool names, so any code that refers to a tool should use the name the gateway gives it. The session's IAM role and the gateway's own authorization control access to the tools.